A mystery-novel plotting assistant shows a column of zeros after its latest graded run, and the author-turned-developer is ready to rewrite the prompt. Some of those zeros may have nothing to do with the prompt.

Zeros with different causes need different handling, yet they are indistinguishable in the score column. For that reason, an eval runner for a Claude app attaches a failure class to every failed attempt. There are four: refusal, harness-or-serving error (a fault in the test plumbing or the service), timeout, and genuine failure. Graded outcomes such as refusals store the class in `grade` or in the row's `meta`, a field in `results.jsonl` that is carried through but never rendered in the report. Harness failures can go in an errors sidecar file instead. With classes recorded, she can separate declined plots from weak plots and from dropped connections.